The director who leads the parks department's Claude for Government organization is on the wrong kind of seat, and she asks the central IT team to fix it while she is traveling. Mei, a tenant administrator, wonders whether she is allowed to touch the account of the person at the top.

She is, with one exception. Release 2026.11.12.1 of Claude for Government let tenant administrators change a Primary Owner's seat tier, unless the organization manages its own billing account. Mei should first confirm that the parks organization doesn't manage its own billing account.

The change is recorded. The Compliance API's `user.seat_tier_changed` activity carries `by_tenant_admin: true` when it is made by a tenant administrator who isn't one of the organization's Primary Owners, which describes Mei.